Working with brain tissue, a postdoc notices that her neurons show a larger share of mitochondrial counts than the other cells in the sample. She wonders whether one cutoff should apply to all of them.

The best practices in the single-cell-rna-qc skill, from Anthropic's bio-research plugin, say that single-cell RNA-seq quality control should consider dataset-specific factors. Some tissues naturally have higher mitochondrial content, and the skill gives neurons and cardiomyocytes as examples. One of its custom workflow examples uses functions from `scripts/qc_core.py` to set separate cutoffs on mitochondrial percentage (`pct_counts_mt`), assuming `cell_type` metadata exists:

```python
adata = ad.read_h5ad('input.h5ad')
calculate_qc_metrics(adata, inplace=True)

neurons = adata.obs['cell_type'] == 'neuron'
other_cells = ~neurons

neuron_qc = apply_hard_threshold(adata[neurons], 'pct_counts_mt', 15, operator='>')
other_qc = apply_hard_threshold(adata[other_cells], 'pct_counts_mt', 8, operator='>')
```

In that example the cutoff is 15 for neurons and a stricter 8 for other cells. Each call returns a boolean mask.